**`sshHostAllowlist` (beta)**

`sshHostAllowlist`, a beta key added for third-party (3P) deployments in Claude Desktop v1.40609.0 (2026-08-27), let admins turn on SSH remote sessions in the Code tab by listing the hosts users could connect to. This value allowed any host:

```json
["*"]
```

Unset, the key kept SSH sessions off unless a Claude Code managed-settings file on the device already allowed hosts. An explicit `[]` kept them off even in that case when the configuration was admin-delivered, meaning device management or trusted remote delivery. On a self-configured install, the device allowlist still applied.